A drama-audiobook producer splits each chapter among cooperating agents: one assigns voices, one marks pacing, one checks pronunciation. When a chapter stalls, the developer's merged log file interleaves all three, and she cannot tell who was doing what.

The Console session viewer for Claude Managed Agents separates the work by thread. In multiagent sessions, its timeline minimap gives each thread its own lane. For detail, she presses `d` to toggle the Inspector side panel and opens the **Threads** tab. There she can see each thread's status and context size, switch between threads, and view a context-size chart for the current thread. To compare how context grew for voices and for pacing, she switches threads and reads each chart in turn.

The viewer is open to Developers and Admins only, from the Console sidebar via **Managed Agents** and **Sessions**.